Anthropic's customer story on Qodo, a company that uses Claude to review and test code, makes an argument about the cost of skipping review. It holds that the tools meant to speed up code generation can introduce quality risks that could cost enterprises millions if their output is not properly reviewed. It singles out high-risk environments, such as payment systems and large-scale customer platforms, where one unreviewed bug could cascade into massive financial losses or security breaches.